Legacy ZDR (Legacy Zero Data Retention) is an arrangement with Anthropic that differs from Enterprise Frontier Safeguards (EFS, in beta) in three ways. Model and capability access is limited, whereas EFS reaches Claude's most capable models. No automated safety monitoring takes place, whereas EFS is checked by monitoring that Anthropic runs. Sealed Safety Data, meaning encrypted prompts, responses, and model reasoning, is not retained, whereas EFS stores it in a bucket in your cloud account.